An organization-scoped key changes what a Ruby program must send to the Claude API. For a personal or service account key with that scope, the workspace ID has to accompany the request, and it goes in the header `anthropic-workspace-id`. The key itself doesn't need to be passed in code: the Anthropic Ruby SDK falls back to the `ANTHROPIC_API_KEY` environment variable when the client constructor receives no arguments.

```ruby
anthropic = Anthropic::Client.new # key read from ENV["ANTHROPIC_API_KEY"]
```